A developer who wants a Claude Managed Agent (beta) to work on an existing codebase needs that code in the session container before the agent starts. The agent should then be able to open files, change them, commit, and push, using `git` commands in its `bash` tool. The feature that provides this is a session resource whose `type` is `"github_repository"`, which clones the repo from GitHub while the session initializes.